An engineer building a roof inspection tool wants to know what one drone picture will add to a Claude request, without paying for an answer just to find out.

The Claude API's token counting endpoint returns the exact input token count without running inference. In the Anthropic Python SDK it is `client.messages.count_tokens`. The user message holds a base64 image block plus a text block, and the number is in `.input_tokens`. Here `MODEL` holds the model ID and `jpeg_bytes` the picture's bytes.

```python
import base64
import anthropic

client = anthropic.Anthropic()
tokens = client.messages.count_tokens(
    model=MODEL,
    messages=[{
        "role": "user",
        "content": [
            {
                "type": "image",
                "source": {
                    "type": "base64",
                    "media_type": "image/jpeg",
                    "data": base64.standard_b64encode(jpeg_bytes).decode(),
                },
            },
            {"type": "text", "text": "Describe the visible damage."},
        ],
    }],
).input_tokens
```

Running this on the original and on a downscaled copy shows how many tokens the smaller version saves.